**The prefix check on Claude Fable 5.1 and blocks from older models**

The prefix check in the Claude API's preserved thinking verifies that the conversation before a replayed `thinking` block is unchanged. Claude Fable 5.1 runs this check, but a block from an older model such as Claude Opus 5 carries no conversation record for it to compare. An edit made ahead of such a block does not invalidate the block. After a conversation migrates from Claude Opus 5 to Claude Fable 5.1, the only turns on which it can break are those that Claude Fable 5.1 produces from then on.